**Delivering hooks and a status line from an organization's console**

An administrator who wants Claude Code to pick up organization-defined hooks or a status line can rely on a change from December 3, 2026. On that date, Claude Code 2.1.336 began including both in the set of settings it takes from organizations managed in Anthropic's Enterprise Admin Console. Hooks that had been saved in that console before the release were included too.